**Legacy key fallbacks in the Zoom plugin's virtual-agent skill**

The virtual-agent skill in the partner-built Zoom plugin for Claude (anthropics/knowledge-work-plugins) puts a condition on support for legacy keys in Zoom Virtual Agent integrations. Its stability strategy reads: "Keep fallback path for legacy keys only where backward compatibility is required." A fallback is therefore recommended only in that case and is not presented as a default for every integration.